**Q: The approval prompts from my custom connector are getting tedious. Can I just hit "Always allow" on everything?**

Click **Always allow** only for servers you trust. A custom connector is a remote MCP server that you added to Claude by URL. It's an unverified service, and its tools can create, modify, or delete data and take actions on your behalf. While you use one, review each tool approval request carefully instead of clicking through, and monitor Claude's actions for unintended effects. For a tool that you don't need at all, select the connector at claude.ai/customize/connectors/yours and set that tool's permission to **Blocked**.